A support agent hears from a customer whose invoice export keeps failing. She needs to know why, and she needs something she can tell them. For customer-reported problems like this, the `incident-investigate` skill of the claude-tag-oncall plugin for @Claude in Slack has a ticket path. Claude finds the root cause from that customer's own failing case. It explains what went wrong in plain language for the reporter, here the agent, who can pass it on. It drafts the customer reply and the fix for a person to review and send. It then follows up to closure. A ticket that stays unresolved is escalated into the open items of the handoff, the summary produced at rotation change, so the incoming oncall is walked through it.